"Please remember this for next time" is a request that carries over: what the customer asked to have remembered is applied in later sessions. The same assistant handles "Can I return this?" or "When will it be delivered?" by drawing on the order and policy systems that the business itself runs, and it covers other order and policy questions that way too. The assistant is the shopping agent, the customer-facing part of the open-source Claude for commerce blueprint for commerce agents on Claude.